Edits to a system prompt, a tool description, or the notes and rules that agents carry belong in fresh conversations when the model is Claude Fable 5.2. Applying them to a saved session is risky: if `system`, `tools`, or any earlier message differs when that session is picked up again, the request may be rejected with a 400 error. The cause of that rejection is the prefix check, and Claude Fable 5.2 answers any request that fails it with status 400.